Priya handles marketing for an independent board game studio. Before a launch she has three questions: how to reach the Reddit users who care about tabletop games, how to keep spending in hand, and how to show the founders what happened afterward.

The Reddit Ads by Markifact plugin, listed in the Claude marketplace, speaks to each one. Markifact's listing says that its Reddit Ads MCP, the part of the plugin that works with Reddit Ads, "targets communities, interests and keywords, manages budgets and audiences, and pulls reports."

For reach, Priya has three kinds of targeting to choose from: communities, interests and keywords. For spending, the listing names budget management, and audience management comes alongside it. For the founders' meeting, she can have reports pulled in Claude. Markifact also states that every change waits for the user's approval, so a targeting or budget edit is held until Priya approves it.